**I'm new to managing this app. If I leave an MCP tool out of `toolPolicy` entirely, is it allowed or blocked?**

Neither. In Claude Desktop on 3P, Claude's calls to a tool without a policy entry are left to the user. Outside Auto mode and bypass permissions mode, a prompt appears for the call, with these choices:

* Approve once.
* Approve for the rest of the task, which is offered for tools that can modify data.
* Grant a standing approval, unless an administrator has set `mcpPersistentAlwaysAllowEnabled` to `false`.

Some tools are handled differently. Built-in connectors apply default policies to certain tools, and in the Claude tab the built-in web search and some read-only tools run with no prompt at all.